MCP, the Model Context Protocol, can be pictured as a USB-C port for AI applications. USB-C gives electronic devices a standardized way to connect, and MCP gives AI applications a standardized way to connect to external systems such as data sources, tools and workflows. The point of the comparison is standardization of the connection.